An administrator looking for Code tab activity in Claude Desktop usage analytics should look for the label **Claude Code**. When reading dates, it helps to know that the times at which Claude Code downloaded the organization's settings follow the browser's time zone, while days everywhere else follow UTC. These conventions belong to the **Desktop usage** page of a third-party (Desktop 3P) deployment.